**I log what the advisor tool returns so I can read it while debugging on Claude Opus 4.8. Will that habit carry over to Claude Opus 5.6?**

Expect the advice to be encrypted. Messages API code that uses the advisor tool and migrates to Claude Opus 5.6 from Claude Opus 4.8, 4.7, 4.6, or Claude Sonnet 5 has two things to do: name a supported advisor model, and plan for encrypted advice.

A related rule covers other starting points. When you come from Claude Sonnet 5.5 or Claude Sonnet 5.6, replace any Sonnet model that you name as an advisor or as a fallback (the model that retries a refused request). The permitted fallback models for Claude Opus 5.6 are `claude-opus-5-5`, `claude-opus-5`, and `claude-opus-4-8`.